A school district's purchasing portal shows "approved by" beside each order that an agent places, filling in the name from the token on the agent's tool call. That label is wrong.

On a self-hosted Claude Managed Agents server, the agent token of a tool call carries two claims by default. `actor_sub` is the subject of the caller that created the session. `actor_iss` is the `issuer_url` of the `auth.issuers` entry, the sign-in provider, that the caller used. Neither claim means that the caller approved the call, so "session started by" is the accurate label.

Setting `agent_identity.actor.enabled` (env `CMA_AGENT_IDENTITY__ACTOR__ENABLED`) to `false` omits both claims. Its default is `true`. Tokens also omit them when an issuer's `subject_claim` names a claim other than `sub` or `oid` and its `stable_subject` is `false`.